Two hundred documents may fit in a 1M-token Claude context window, but including all of them can work against the task. A bigger window supports lengthy, complex prompts, while accuracy and recall degrade as tokens pile up. Selecting the material therefore carries the same weight as the available space. The name for this degradation is context rot.